Rotation and replacement of a customer-managed key (CMEK) are separate operations with different costs. A CMEK is the key in your own key management service that Anthropic encrypts your data with. Rotation changes the key material within the same key, and nothing in the Claude Console has to change for it. Replacement means moving to a different key, which on Claude Platform requires a new workspace because an attached key is permanent. CMEK is available with Enterprise Frontier Safeguards (beta) or Enterprise Data Controls.